**Glossary of Terms from Anthropic's Claude Download Page**

**Claude Duet.** The download page describes Claude Duet as a proactive AI agent for work.

**Pairing.** The Claude desktop and mobile apps can be paired. With the two paired, a user shares a task from the phone and Claude can get started on it in Cowork, which hands the task to the desktop.

**Connectors.** These allow Claude to work with tools like a user's apps and databases.

**Web-based connectors.** Google Drive and Slack are examples. Connectors of this type work wherever Claude is used, whether on web, desktop, or mobile.

**Device-specific apps.** On mobile, Claude can also connect to apps of this kind, such as Maps and iMessage.

**MSIX and PKG installers.** The Claude desktop app supports standard enterprise deployment through these two installer formats. MSIX is for Windows and PKG is for Mac.

**Version control of updates.** An organization deploying the desktop app can control version updates in order to test and approve them on its own timeline.

**Automatic SSO authentication.** SSO stands for single sign-on. In an enterprise deployment of the desktop app, managed devices get this authentication automatically.

**Extension pre-approval.** Organizations can pre-approve which desktop extensions their team can access. Desktop extensions connect Claude with local tools and files from the desktop app.